**Q: I expect `srt-proxy` to start serving as soon as it launches and to keep running if my decider goes away. Is that so?**

Neither is the case. `srt-proxy`, the standalone HTTP proxy of Anthropic's Sandbox Runtime, depends on the decider, the separate process that rules on requests. It serves its listener only after the decider's hello message has arrived.

The proxy exits in any of these situations:

- The lifeline ends. This is the pipe that the host holds and passes with `--lifeline-fd`.
- The decider's stream ends or breaks the protocol.
- The listener fails.

A decider whose stream closes therefore takes the proxy down with it, and so does one that sends something the protocol does not permit.